**Who makes Devin, and is it actually used by big organizations or mostly by hobbyists?**

Devin is made by Cognition, a software startup based in North America and a customer of Anthropic's Claude Platform. It launched in early 2024 and is one of the first AI software engineers. Large organizations do use it: Anthropic's customer Q&A with Cognition says the company has deployed its AI engineers across enterprises including Goldman Sachs, Mercedes-Benz, and the US Army. The same Q&A describes Devin as having become an established name in AI engineering and enterprise AI transformation since its launch.